No undo period exists for content that a Compliance API caller removes permanently. Once the call has gone through, there is nothing left for the API to return. An automation that might remove content in order to apply data loss prevention rules therefore needs its steps in a fixed order, with retrieval and archiving ahead of removal. The irreversible operation is the hard-delete, triggered by whoever calls the `DELETE` endpoint.